The maintainer of an open-source library wants Claude to help only when a contributor asks for it in a comment, and to stay out of the way otherwise. With Claude Code Action v1.0 he gets this by leaving the `prompt` input out of the workflow:

```yaml
- uses: anthropics/claude-code-action@v1
  with:
    anthropic_api_key: ${{ secrets.ANTHROPIC_API_KEY }}
```

The action picks its mode automatically. With no `prompt` but a mention of @claude, it runs in interactive mode, which waits for and responds to @claude mentions and creates tracking comments that show progress. When there is neither a `prompt` nor an @claude mention, no action is taken. Adding a `prompt` would change the behavior, since that selects automation mode, which runs immediately without waiting for a mention.